**Q: I'm building a pricing calculator on Claude Sonnet 5.6. Users ask things like "What's the total? Number only." Is it fine to append our current context as a system message after that question?**

Avoid that placement. On Claude Sonnet 5.6, a mid-conversation `role: "system"` message positioned right after a question that asks only for a calculation's result can make the model skip thinking and return a wrong answer. The model supports these messages in the Claude API; this particular combination is the exception.

Put the text in the user message instead, ahead of the question:

```json
{"role": "user", "content": [
  {"type": "text", "text": "<app context>"},
  {"type": "text", "text": "What's the total? Number only."}
]}
```